A podcast-transcript summarizer in C# needs to log how many tokens Claude wrote and why each response ended. The developer knows the Claude API's JSON fields, `output_tokens` and `stop_reason`, but running `strings` on `Anthropic.dll` and grepping for them returns nothing. She wonders whether the SDK exposes them at all.

It does. Properties in the Anthropic C# SDK are the PascalCase equivalent of the snake_case wire fields, meaning the names in the API's JSON. The search came up empty because the DLL stores those snake_case names differently, so `strings` does not surface them.

```csharp
Console.WriteLine(response.Usage.OutputTokens); // output_tokens
Console.WriteLine(response.StopReason);         // stop_reason
```

With a known wire name, the practical route is to write the PascalCase property and compile. A wrong guess appears as compiler error `CS1061`.